`X-Build` and `x-build` look like two headers, yet the `anthropic` Python SDK 1.x counts them as one and keeps the later entry. It makes no difference whether the two spellings were given in the same place or in different ones. The rule, case-insensitive merging, spans all four ways of supplying custom headers: `default_headers`, `extra_headers`, `with_options(default_headers=...)` and `ANTHROPIC_CUSTOM_HEADERS`.